Which beta header unlocks mouse and keyboard control? A developer at a recycling depot has been hunting for one, hoping to let Claude log truck weights in a desktop scale program.

With `computer_toolset_20260801`, there is none to find. The computer use tool is switched on by one entry in the `tools` array of a Messages API request, sent with a user prompt that calls for desktop interaction. Other tools are optional.

```json
{
  "model": "claude-opus-5-6",
  "max_tokens": 1024,
  "tools": [{"type": "computer_toolset_20260801"}],
  "messages": [{"role": "user", "content": "Log truck 14 in the scale program."}]
}
```

The header question still matters for some models. Claude Opus 4.7, Claude Opus 4.6, Claude Sonnet 4.6 and Claude Opus 4.5 support computer use only through `computer_20251124`, which requires a beta header. Claude Opus 5.5 on the Claude API accepts only the toolset and returns a 400 error for earlier versions.